**The EFS role ending in `maintenance` can delete things in my bucket, so it can wipe out object versions, right?**

No. In Enterprise Frontier Safeguards (EFS, beta) customer-owned storage on Amazon S3, the `maintenance` IAM role adds delete markers, but it never removes an object version.

Under `slab/`, `media/`, and `slab-manifest/`, it can read objects, write objects, and place delete markers on them. It also reads the bucket's configuration and the inventory reports stored under `inventory/`. Listing is allowed on those four prefixes: `slab/`, `media/`, `slab-manifest/`, and `inventory/`. One permission spans the whole bucket, which is listing unfinished multipart uploads. On your bucket's KMS key, the role holds `kms:GenerateDataKey` and `kms:Decrypt`.